**Q: Am I right that the Builder stage at Code with Claude: Extended Tokyo was pitched around the idea that people without a computer science background can ship software?**

That's right. Anthropic introduced the Builder stage, one track of the 11 June 2026 event, with this claim: "You don't need a CS degree or an engineering team to ship real software anymore. You need a problem you understand and the will to solve it." CS here stands for computer science. As for content, the track was billed as showing working demos, real code, and the techniques behind each of them.